Linking a Claude Enterprise seat to Claude Code happens automatically once the user signs in successfully with corporate credentials through Enterprise SSO (single sign-on). To get there, the user installs Claude Code, types `claude` in a terminal, and is asked for a login method. The option to pick is "Claude account with subscription". Not every seat carries Claude Code access: Standard seats on legacy seat-based plans and Chat seats on usage-based plans do not, whereas Premium, Chat + Code and Claude Enterprise seats do.